**Q: What does "Open in editor" do in a Claude Code Desktop WSL session? Plain Windows VS Code?**

It opens VS Code connected to your Linux distribution. In a WSL session, where Claude Code Desktop on Windows runs the Code tab session inside a WSL 2 distribution, "Open in editor" makes that connection through Remote - WSL, VS Code's way of working inside WSL. The editor is therefore attached to the same distribution in which the session's Claude Code process, tools, and git are running. Details on Remote - WSL are at https://code.visualstudio.com/docs/remote/wsl.